"SEC Compliance Checklist for Client-Facing Content" (`sec-compliance-checklist.md`) is a reference file for the compliance skill in Anthropic's Claude for Financial Advisors plugin. It describes itself as a snapshot of the rules as of July 2026 and says that high-stakes reviews should be verified against current SEC guidance. Its later parts cover language red flags, a library of disclosures, books and records under Rule 204-2, broker-dealer rules, and a rubric for assigning verdicts to reviewed content.